## `file_upload` and host files

`file_upload` is a member tool of the beta browser toolset (`browser_toolset_20260801`) in the Anthropic TypeScript SDK. It lets the page the model is browsing read files from the browser host. Since visited pages can steer the model's actions, a developer has two acceptable choices: pass a `filePolicy` option, which the SDK runs on each `file_upload` call before it reaches the driver, or leave `file_upload` off. The member is off unless it is enabled through the `configs` option.